`results.jsonl` is required in each variant directory of a Claude app eval built with the claude-api skill, and `baseline` is no exception. A variant is one version of the app, stored as `baseline` or `v<N>`. The eval's runner writes the file with one JSON object per case, covering the scores, the perf (performance) metrics and the tags. The report builder relies on it for a variant's numbers, so a variant directory that lacks `results.jsonl` has no data in the report.